**Programmatic tool calling and parallel calls**

Programmatic tool calling (PTC) is a Claude API beta (`advanced-tool-use-2025-11-20`) in which Claude writes code that invokes tools from the code execution environment, and that code can make many calls in parallel. In the Claude Cookbook example published November 24, 2025, `claude-sonnet-4-6` wrote Python that built one `get_expenses` call per team member. The tool returns an employee's expense line items for a quarter. The code then ran the whole list together with `asyncio.gather`.

```python
expense_tasks = [
    get_expenses({'employee_id': member['id'], 'quarter': 'Q3'})
    for member in team_members
]
expenses_results = await asyncio.gather(*expense_tasks)
```